**Installed a plugin from the Claude Code CLI and assumed it would be saved to my Claude account for Cowork. Wrong?**

Yes, that assumption is mistaken. Plugins installed from the Claude Code command line aren't added to your Claude account. The plugins saved to your account are the ones you add in claude.ai or the Claude desktop app, from **Customize** in the sidebar (or **Plugins** if the sidebar shows that instead). A plugin on your account also loads in your Cowork tasks, and Claude Code picks it up when you sign in there with the same account. To have the plugin in Cowork through your account, add it in claude.ai or the desktop app.